**`crossSessionInbound` in `~/.claude/settings.json`**

`~/.claude/settings.json` is one place to set Claude Code's `crossSessionInbound` key, which governs messages arriving from your other sessions. With `accept` there, a non-interactive `claude -p` worker takes cross-session messages unattended:

```json
{
  "crossSessionInbound": "accept"
}
```

Two limits come with this location. The value isn't specific to the worker, so your other sessions pick it up as well. It also doesn't override a `hold` or `refuse` that a project sets.